Building a school timetable takes a scheduling agent many passes. Its history fills up with Claude's thinking blocks from earlier passes and with room-availability lookups that are long out of date. The developer wants that stale material removed by a fixed rule, and has no use for a recap of it.

Two Claude API features are easy to confuse here. Compaction summarizes: Claude writes a summary on the server, and it takes the place of the older turns. Context editing clears old tool results or old thinking blocks by rule instead of summarizing them. Since the unwanted content is exactly old lookups and old thinking, context editing is the feature to use. Compaction, available in beta on demand or at a token threshold, would fit a different need, such as condensing the earlier discussion with the school administrator while retaining its gist.